# How to Fill In the Prospect-Intake Analyst Handoff

The prospect-intake skill in Anthropic's Claude for Financial Advisors plugin has an analyst handoff template with three sections: 1. Per-Account Line Items, 2. Data Quality Flags, and 3. Inferred vs. Read. These steps cover the first two.

**Step 1. Start one block per account.** The template's instruction is "repeat this block per account". The block heading gives the account type/registration and the custodian/provider.

**Step 2. Complete the date and restrictions line.** Enter the statement/export date. Under Restrictions, record items such as in-service withdrawal rules or vesting, or write "none noted".

**Step 3. List the holdings.** Each row starts with a ticker or fund name under these five columns:

```markdown
| Holding | Shares/Units | Value | Cost Basis | Fees |
|---|---|---|---|---|
```

**Step 4. Mark what is absent.** When the file does not show the custodian/provider, the statement/export date, the share quantity, the value, the cost basis or the fees, fill that field with "— not shown on file provided". The Restrictions field uses its own wording, "none noted".

**Step 5. Record data problems.** Move to Data Quality Flags, a table with three columns:

```markdown
| Account/Line Item | Flag | Note |
|---|---|---|
```

Name the account or holding, choose a flag, and put the detail in the note. The template offers four flags: illegible/partial scan, missing cost basis, stale statement date, and duplicate account.

Once the accounts are listed and the flags are entered, the remaining work is Inferred vs. Read, which records where each figure came from.